**Q: Why does ip-legal's setup ask which countries I care about? Is that just background color?**

No, three other skills in the plugin depend on it. In the ip-legal plugin (GitHub repository anthropics/claude-for-legal), the jurisdiction footprint gathered by the cold-start interview feeds /clearance, /fto and /portfolio. The interview gives the reason itself: every trademark clearance check and every freedom-to-operate (FTO) triage needs to know which jurisdictions matter, and the portfolio register tracks renewals in each one. So the places where you hold registrations and where you enforce become working inputs for clearance, FTO and renewal tracking.